**Letting Claude see pictures that a tool returns**

A website-testing product uses the Claude API's MCP connector to let Claude call a tool that captures page screenshots. The developer built an extra step that turns each screenshot into a text description for Claude, and layout bugs get lost in that conversion.

The MCP connector supports images from MCP tools, launched in beta on December 18, 2026. When a request carries the `mcp-client-2026-11-21` beta header, Claude receives the images that a tool returns, so it works from the screenshot itself and the description step becomes unnecessary.

The images also come back to the application: the response includes them in the `mcp_tool_result` block, which holds the tool's result. The testing product can read each screenshot from that block and place it beside Claude's findings in its bug report.